**I've been on call for years, and incidents and alerts are what I care about. I'm assuming the Coralogix plugin for Claude has tools for both. Does it?**

It does. The Coralogix plugin's listing in the Claude marketplace shows two tools for incidents, `list_incidents_v1` and `get_incident_details_v1`, and two for alerts, `get_alert_event_details_v1` and `manage_alerts`. The listing describes inspecting incidents and alert details as something Claude can do for you through natural language. Beyond those four, the plugin also has `manage_parsing_rules` and `get_datetime`. Note that `manage_alerts`, `manage_parsing_rules` and `get_datetime` have no `_v1` suffix. The listing gives only tool names, so it doesn't spell out which operations the two `manage_` tools support.